**The returned response as the cutoff for storage**

The moment a Claude API response comes back can mark the point after which Anthropic stores neither the prompt nor the response at rest. That cutoff is not absolute, because Anthropic may still store data where the law requires it or where it is needed to combat misuse. The arrangement that works this way is legacy zero data retention (Legacy ZDR). Customers who want to know what remains retained under such an agreement can read Anthropic's zero data retention article at privacy.claude.com.